**Reset memory**

**Reset memory** is an option in Claude Desktop 7.37095.0 or later on third-party (3P), where sessions run on the device. It appears after a user turns off **Use memory in sessions** in **Settings > Your Claude**. Selecting it turns memory off and deletes the notes that Claude uses in tasks, chats, and projects on that device. Two things survive a reset: the `CLAUDE.md` instructions file, and any notes Claude saved on the same device for a different organization.